**One Claude Tag Bundle edit touched repos in two GitHub orgs. How is that laid out in the Activity Feed event?**

The `ccr_agent_proxy_profile_updated` event has two items in `github_access_changes`, one per GitHub organization whose access changed. Each item reports:

* **Write access by name:** `repos_added`, `repos_removed`
* **Write access by GitHub ID:** `repo_ids_added`, `repo_ids_removed`
* **Read-only status by GitHub ID:** `read_only_repo_ids_added`, `read_only_repo_ids_removed`

Work from the IDs, since a name can be out of date. There are two separate cut-off flags: `repos_truncated` is `true` when a long list of write access changes was cut, and `read_only_repo_ids_truncated` does the same for read-only changes. Adding or removing an `owner/*` entry lists no write access repositories. The Claude Tag API is in beta for Claude Enterprise organizations only.